An HTTP 502 from an Anthropic MCP tunnel, with no `request started` entry in the log of mcp-proxy (Anthropic's proxy), means that cloudflared, the tunnel agent, had not finished registering or that a rolling update was under way. The `/create-docker-mcp-tunnel` command says to wait for four `Registered tunnel connection` lines and retry. They can be checked with:

```bash
docker compose logs cloudflared | grep -i "Registered tunnel connection"
```